**Cowork access on Claude Team and Enterprise plans**

Cowork access on Claude Team and Enterprise plans is controlled by admins. This matters for scheduled tasks, the recurring jobs Claude runs on a schedule or on demand. For accounts with the legacy message box that shows **Chat** and **Cowork**, scheduled tasks on web and mobile are in beta on Team plans, and on Enterprise plans an owner needs to enable Cowork there first. The settings are covered in the guide "Manage Cowork on Team and Enterprise plans (Legacy)."